# Decision guide: do you need a Claude Code plugin?

A Claude Code plugin packages components such as skills, subagents, hooks, and MCP servers into one installable directory. These questions show whether it fits your need.

**Do you want Claude Code inside your editor?** Then a Claude Code plugin is the wrong thing to look for. In VS Code, use the VS Code extension. In a JetBrains IDE, use the JetBrains plugin, which despite its name is not a Claude Code plugin.

**Do you want one skill, subagent, hook, or MCP server?** Each of these works by itself in Claude Code, with no plugin around it. Save a skill in `~/.claude/skills/`, for instance, and every project on your machine has access to it.

**Do you want several components handled as one unit?** This is the case plugins are for, and it has two directions:

| Goal | Action |
|---|---|
| Get a setup someone else built, with one command and updates from its marketplace (the catalog that lists it) | Install a plugin |
| Share your own setup | Make a plugin |
| Install your setup in many projects | Make a plugin |
| Publish versioned releases | Make a plugin |

**Is the ongoing cost acceptable?** Once enabled, a plugin takes part in every session, including the ones where you never touch it. For each skill, agent, and command that Claude can invoke on its own, the name and description are in Claude's context on every turn so that Claude knows the item exists. Those tokens count toward your usage and shrink the room left in the context window, even when nothing from the plugin runs.